**Q: I run Claude Code in auto mode with sandboxed commands. If a command names a couple of hosts and opens many connections to them, does each connection wait on another classifier call?**

No, there is one review for the command. The classifier, which is the model that reviews actions for you in auto mode, judges the hosts a sandboxed command names together with the command itself. After that single review, Claude Code checks the command's connections against the approved hosts on its own and doesn't call the classifier again. A command that makes many connections to its named hosts therefore doesn't add a classifier round-trip for each one.